**Where the token for reading a federation rule comes from**

Reading a workload identity federation rule by ID through the Claude API takes an OAuth access token scoped to `org:admin`, and an Admin API key will not be accepted in its place. Two routes lead to such a token. A workload identity federation rule can supply it, or a person can log in with the scope requested by running `ant auth login --scope org:admin`. Either token then authorizes Get Federation Rule, `GET /v1/organizations/federation_rules/{federation_rule_id}`.